Which identity does a container use when it has two? A developer of a laundromat support chatbot inherited a Compose file that sets `AWS_ACCESS_KEY_ID`, `AWS_SECRET_ACCESS_KEY` and `AWS_SESSION_TOKEN`, and also `AWS_BEARER_TOKEN_BEDROCK`. He assumed that the three AWS keys were in charge.

They are not. An SDK client for Claude in Amazon Bedrock (the `bedrock-mantle` endpoint) chooses credentials in this order:

1. Credentials that the code passes when it creates the client.
2. `AWS_BEARER_TOKEN_BEDROCK`, which holds a bearer token. AWS calls this token an Amazon Bedrock API key, and it replaces request signing.
3. The client's AWS credential chain, which includes those three key variables.

His code passes no credentials, so the chatbot has been calling Claude with the bearer token. To use the AWS keys, he can remove `AWS_BEARER_TOKEN_BEDROCK` from the Compose file or pass credentials at client creation, which outranks both.